Without `CMA_STORE__CREDENTIALS_ENCRYPTION_KEY`, one of the database settings, a self-hosted Claude Managed Agents server upgraded from 0.14.0 or earlier has no encryption key, and it needs one to start. Set it as part of the upgrade. A deployment that previously ran with no encryption key has one more task once the upgrade is done, because its stored credentials don't work until you run:

```bash
cma-server reseal
```